**How do I get Claude Code running commands again after "task output swap refused"? If there's a symlink, do I delete whatever it points at?**

Leave the link's target in place. The error means the path to a Bash command's output file no longer leads to the file Claude Code created, and there are two ways to recover.

One is to set the environment variable `CLAUDE_CODE_TMPDIR` to a fresh directory and restart Claude Code.

The other is to inspect your project's directory under the Claude Code temp directory, for example `/private/tmp/claude-501/-Users-you-my-project`. If that entry is a symbolic link, or a directory that has no reason to be there, remove the link or the directory itself, then restart. On versions before v2.1.260, also upgrade, since they sometimes showed the message with no link or moved directory present.